While debugging a reminder bot for a tutoring agency, a junior developer prints the stored conversation. She typed one sentence and expected to find one question and one answer, but the list holds several more entries, and she suspects a bug in her Python loop.

Extra entries are normal for a Claude API conversation with multiple tools, which are functions that Claude asks the application to run. The Claude Academy course "Building with the Claude API" describes the history like this:

- A user message with the request.
- An assistant message containing both text and tool use blocks, where a tool use block requests a tool call.
- Tool result messages, which carry what a function returned.
- Follow-up assistant messages.

In the course's reminder example, one tool result reads "Monday, June 27, 2050 12:00:00 AM". She can compare her printout with this structure to see whether a step is missing.